Hybrid search with contextual BM25 pairs embedding search with BM25 keyword search, both making use of chunk-specific context. The summary table of the Claude Cookbook guide "Enhancing RAG with contextual retrieval" (September 13, 2024) lists it at 86.43% Pass@5, 93.21% Pass@10 and 94.99% Pass@20 on the codebase dataset, with Pass@k checking for the correct chunk in the first k results. The guide's printed evaluation run for the same method shows different figures: 88.86%, 92.31% and 95.23%.